`ProspectorCompany` is the Common Room object type for companies that are not yet in Common Room. Its filters and fields are limited to firmographic and technographic data: industry, size, geography, funding, revenue and tech stack. It carries no signals, no scores and no activity. The prospect skill in the partner-built Common Room plugin directs Claude to this type for net-new lists, territory planning and top-of-funnel expansion.